**Q: Subagents in Claude Code always start from a blank slate, so there's no way to hand one my whole conversation, correct?**

There is a way: a fork. An ordinary subagent gets fresh, isolated context, built from things like its own system prompt, the skills in its `skills:` field, and what the lead agent passes in the prompt. When the subagent is a fork, Claude Code loads three things from the parent instead: the conversation so far, the system prompt, and the tools.

That difference matters when a task depends on what you've already discussed. A fork begins with that history, while a regular subagent knows only what it was given at launch.